**Pre-approving tools with a CLI argument in GitHub workflows**

To approve certain tools ahead of time when Claude Code runs through the `anthropics/claude-code-action` step, join their names with commas and pass the list in the step's `claude_args` string. Claude Code accepts two spellings of the flag that takes this list: the camel-case `--allowedTools` and its alias `--allowed-tools`. Replace the placeholder names below with real tools.

```yaml
- uses: anthropics/claude-code-action@v1
  with:
    claude_args: "--allowed-tools FIRST_TOOL,SECOND_TOOL"
```